Keep-tail compaction reaches the most models on the Claude API, where 18 are listed for this Messages API beta. It replaces older turns with a summary and leaves recent turns verbatim. The Fable entries are Claude Fable 5.2, 5.1 and 5. Mythos contributes Claude Mythos 5.2, 5.1, 5 and Mythos Preview. Opus covers Claude Opus 5.6, 5.5, 5, 4.8, 4.7 and 4.6. Sonnet covers Claude Sonnet 5.6, 5.5, 5 and 4.6, and Claude Haiku 5.5 completes the set.